After each outage, Rosa writes two documents: one for customers, and one for engineers that names the code releases under suspicion. She heads support at a scheduling software company and has been making the second by copying the first and adding the technical parts.

A single Claude Cowork run can produce both. Rosa adds this line to her incident review prompt:

```
write an internal appendix with the suspect deploys; keep the customer doc to impact and remediation
```

The instruction separates internal material from external material. The suspect deploys go into an appendix meant for her own company, while the customer document covers only the impact and the remediation. Rosa no longer needs a second pass to get the engineers' version.